`retries_exhausted` covers more than its name suggests. As an idle stop reason in Claude Managed Agents (beta), it means that the agent's turn failed on an error, in one of two ways: the retries ran out, or the error was one that can't be retried, such as a billing failure. It describes the agent's turn only. A workflow run, the background execution of a multi-agent program that the agent wrote, might still be running at the moment this idle arrives.